An architect choosing a model for jobs that run unattended asks what qualities other teams look for. Cognition, the maker of the AI software engineer Devin, routes work across multiple models, and CEO Scott Wu gave Anthropic three reasons Claude suits Devin's autonomous, long-horizon work. The first is following through on long-running tasks. The second is intelligent use of tools: Devin gives the model the PR (pull request), the commit history, files of the codebase, and the ability to ask a clarifying question, and Wu said it takes a certain intelligence to know how to use these, or when to use a tool at all. The third, which he called more subjective, is expanding a two-line task description into the details the user meant. Wu said Cognition has often found Claude models perform particularly well at that.